An agent that gathers council meeting minutes with `claude-sonnet-5-5` needs to learn about side effects: a PDF began downloading, a link opened a second tab, a pop-up was closed. The developer was appending such notes to the page text.

The browser toolset class in the Python and TypeScript SDKs (beta) has a dedicated place for them. In the report returned by `_browser_state` (TypeScript: `browserState`), the driver puts whatever changed since its previous report into `state_changes`. Four kinds of change go there: opened tabs, download events, navigations refused by the driver's request hook, and native dialogs the driver dismissed.

They reach Claude by two routes. Refused navigations and dismissed dialogs aren't API state changes, so the SDK turns them into text outside the `browser_state` block. The driver still lists all four kinds together in `state_changes`.